**Q: Quick check on `anthropic_telemetry_destinations` in the Anthropic Terraform provider: setting `max_items = 0` fetches everything rather than nothing, right?**

Right. `max_items` is a Number that sets the maximum number of items to fetch, and the data source fetches all items when the argument is 0 or is left unset. It is one of two arguments on `anthropic_telemetry_destinations`, both optional. The other is `workspace_ids`, a List of String that filters destinations by workspace. To cap the result, give `max_items` a positive number. This block fetches at most 10 destinations:

```hcl
data "anthropic_telemetry_destinations" "capped" {
  max_items = 10
}
```